**A finished turn with no ticket tools in it**

A turn can complete even though the agent never gained access to its MCP server. When Anthropic can't get a valid token while connecting, or the server rejects the token, a Claude Managed Agents session using a `wag` credential (workload authorization grant, beta) carries on without the server's tools. The sign of trouble is a `session.error` event. A refused grant or token is labeled `mcp_authentication_failed_error`, and an unavailable token endpoint is labeled `mcp_connection_failed_error`.